**Editing prompts so that file paths work in Claude Managed Agents (beta)**

An agent in Claude Managed Agents follows the paths in its instructions, and those paths have to match where the platform puts things. Suppose a cloud session attaches a spreadsheet export with this resource entry:

```ts
{ type: "file", file_id: file.id, mount_path: "/finance/q3.csv" }
```

*Draft:* "Open /finance/q3.csv, fix the totals in that file, and save a summary."

This draft has three problems.

1. The input path is wrong. A `mount_path` is rooted under `/mnt/session/uploads/`, so the export sits at `/mnt/session/uploads/finance/q3.csv`, and the `finance` directory is created automatically. Nothing exists at the bare `/finance/q3.csv`. Had `mount_path` been left out, the location would be `/mnt/session/uploads/<file_id>`.
2. The instruction to fix the file in place cannot be carried out. Mounted files are read-only, so a corrected copy needs a new path.
3. No destination is named. The agent's working directory defaults to `/workspace`, while the Files API captures what is written to `/mnt/session/outputs/`.

*Revision:* "Read /mnt/session/uploads/finance/q3.csv. Write the corrected table to /mnt/session/outputs/q3_fixed.csv and a summary to /mnt/session/outputs/summary.md."

The revision also depends on the agent's tools: `write` or `bash` must be enabled, or the agent cannot create either file.

A self-hosted sandbox, where tools run in a container on the developer's own infrastructure, needs a different destination. It has no `/mnt/session/outputs/`, and its worker uploads no deliverables. There the agent's system prompt names an output directory under the working directory, spelled out as a full path, and the developer collects the files from it.